Suppose a logistics startup runs its route-planning agent's sandbox on its own machines and wants the agent to pick up dispatch procedures from a GitHub repository automatically.

That combination isn't supported in Claude Managed Agents (beta). Loading procedures this way uses repository skill discovery: a session mounts the repository through a `github_repository` resource, and its root `.claude/skills` directory is scanned at session start for skills, which are folders containing a `SKILL.md` file. Discovery runs in cloud sandboxes, and self-hosted sandboxes don't support GitHub repository resources.

To load skills from the repository, the startup needs a session in a cloud sandbox. Each procedure then goes at `.claude/skills/<skill-name>/SKILL.md` in the repository root, and the agent's `read` tool, enabled by default, must stay on.